**One item at a time means workflows disabled, right?**

*My client asked for a researcher, a drafter and an editor working together on each article, one article per request. I read the Claude Managed Agents rule as: single item, so set `workflows: {"type": "disabled"}`.*

That reading stretches the exception too far. In Claude Managed Agents (beta), disabling dynamic workflows (runs that handle work with many pieces) applies to one narrow case: a single agent delegating one question's reading to copies of itself, through a roster whose only entry is `{"type": "self"}`.

A team of helpers or specialists that someone asked for is a team, even when it handles one item at a time. Your researcher, drafter and editor setup therefore keeps `"workflows": {"type": "enabled"}` in the coordinator's `multiagent` block, along with a `system` prompt line saying when to start a workflow run.